A plant investigating a defect gets several possible causes, ordered by how well the evidence backs them, with the facts for and against each one laid out. It does not get a lone verdict. That output format, "ranked candidates with supporting and contradicting evidence," is what the root-cause-capa skill requires of Claude. The skill ships in the Claude for Manufacturing plugin, published in Anthropic's GitHub repository claude-plugins-official.